**Building a monthly table step by step**

Andre, an IT manager and organization owner at a state licensing board, wants a table of October's Claude usage per model, ordered to suit his report. He also hoped to fetch the entire quarter in one go.

The **Breakdown** tab (beta) of the **Analytics** page in the Claude government organization admin portal produces the table. After opening **Usage > Analytics** and selecting **Breakdown**, Andre does the following:

1. He sets **First day** to October 1 and **Last day** to October 31. A range can be up to 31 days.
2. He sets **Group by** to show models; the tab can also group by member or product.
3. He sets **Each row covers** and **Sort by**.
4. He clicks **Apply**.

The quarter exceeds the 31-day limit, so Andre runs one range for each of the three months.